# Code review: a weather tool function ported from C# to Java

A teammate moved a weather tool between two Claude SDKs. Both versions use the tool runner, the beta helper that executes a tool's function when Claude calls the tool. The review concerns only that function.

The C# original is the `Run` delegate of a `BetaRunnableTool`:

```csharp
Run = (toolUse, _) =>
{
    var location = toolUse.Input["location"].GetString();
    return Task.FromResult<BetaToolResultBlockParamContent>(
        $"Weather in {location}: 20°C, sunny"
    );
},
```

**Comment 1: drop the key lookups.** C# pulls each argument out of `toolUse.Input` by name and converts it with `GetString()` or `GetDouble()`. The first Java draft tried to copy that. A Java function is handed an already parsed instance of the tool's input class, so with an input class `GetWeather` that has public `location` and `unit` fields, it reads `input.location`.

**Comment 2: change the wrapper.** The C# delegate returns text through `Task.FromResult<BetaToolResultBlockParamContent>(...)`. Java expects a `BetaToolResultBlockParam.Content`, and the draft returned a plain `String`. Pass the text to `BetaToolResultBlockParam.Content.ofString()`.

**Comment 3: use the real service.** The draft hard-coded its reply because the author thought the tool could not reach application objects. It can. The function is a lambda, so the `WeatherService` instance that the application has already built is available inside it.

The approved Java version:

```java
WeatherService weatherService = new WeatherService();

BetaRunnableTool getWeather = BetaRunnableTool.of(
    GetWeather.class,
    input -> BetaToolResultBlockParam.Content.ofString(
        weatherService.currentWeather(input.location, input.unit)));
```

Here `currentWeather` returns a `String`. If the service later produces a JSON object or a number, encode it as a string before wrapping it.